**Reading the access log of a Managed Agents webhook handler**

Four outcomes can appear in the log of Anthropic's sample Python handler for webhook-triggered self-hosted workers in Claude Managed Agents (beta). The endpoint is defined in the Claude Console to listen for `session.status_run_started`, the event that should start the worker.

| Status | Body | Meaning |
| --- | --- | --- |
| 401 | `{"error": "signature verification failed"}` | The delivery failed verification. |
| 200 | `{"status": "ignored"}` | The event was verified but is of another type. |
| 200 | `{"status": "ok"}` | The queued work finished. |
| 503 | `{"status": "shutting down"}` | The handler caught `asyncio.CancelledError`. |

All four come from one function. Here `client` is an `anthropic.AsyncAnthropic` instance, `inflight` is a set of running tasks, and `run_queued_work()` drains the work queue:

```python
async def handle(raw: bytes, headers: dict[str, str]) -> tuple[dict[str, str], int]:
    try:
        event = client.beta.webhooks.unwrap(raw.decode(), headers=headers)
    except standardwebhooks.WebhookVerificationError:
        return {"error": "signature verification failed"}, 401
    if event.data.type != "session.status_run_started":
        return {"status": "ignored"}, 200
    task = asyncio.create_task(run_queued_work())
    inflight.add(task)
    task.add_done_callback(inflight.discard)
    try:
        await asyncio.shield(task)
    except asyncio.CancelledError:
        return {"status": "shutting down"}, 503
    return {"status": "ok"}, 200
```

A 401 originates in `client.beta.webhooks.unwrap`, which both verifies and parses the delivery. The exception class belongs to `standardwebhooks`, installed through the `anthropic[webhooks]` extra.

A 200 alone doesn't tell you that work ran, since the status code is identical for an ignored event and a completed drain. The body separates them. The `ok` response is sent only once the task has ended, so that request stays open while the work runs.

A delivery that drops or times out is not a cancelled work item. Because the task is awaited through `asyncio.shield(task)`, it carries on without the request, and the handler's `shutdown()` function is the only thing that cancels it.